A company website and a set of internal tools, both built and maintained with the company's own product, serve in an Anthropic case study as evidence of the versatility of AI-driven development. The company is Lazy AI, maker of a Claude-powered platform for building web apps. In the words of its CEO, Peter Szalontay, "even a large part of Lazy AI was built on Lazy AI!"